A fitness-coaching app on Claude Sonnet 5.6 has a fixed system prompt and fixed tools, yet some chats fail. Looking closer, the developer finds that her serializer discards reasoning entries with no text as clutter, and that chats resumed the next day are reassembled from database rows.

Each habit is a known cause of prefix check failures. The Claude API runs this check when thinking blocks go back to a model with preserved thinking, such as Claude Sonnet 5.6. It fails if `system`, `tools`, or an earlier message changed, or if a thinking block between others was left out or moved. Skipping thinking blocks whose text is empty is one cause, and rebuilding a saved conversation is another. She should send each assistant turn back exactly as the API returned it, empty thinking blocks included, and resend the conversation's original copy of `system` and `tools`.